Authentication for a vault lookup on Google Cloud (Anthropic managed) uses an access token sent as a bearer credential. A vault stores credentials that agents use in Claude Managed Agents sessions, and retrieving one is in beta. The sample curl call also sends `anthropic-version: 2026-10-21` and `anthropic-beta: managed-agents-2026-04-01`. Its token is produced inline by the gcloud command inside this header:

```bash
-H "Authorization: Bearer $(gcloud auth application-default print-access-token)"
```